Francisco Castro, VP of Engineering at the AI creative platform Magnific, described the limits of the models that orchestrated Magnific's tools before it adopted Claude. "Earlier orchestration models were fine for single-step prompt rewriting but struggled with long, multi-step creative tasks," he said. He named three failures: "They lost track of the brief across turns, called the wrong tool, or stopped before the job was done."